**Acceptance checklist before handing over a hillclimb results page**

Use this list after building a custom HTML results page, separate from `report.html`, for an eval hillclimb in the Claude API eval workflow. A variant is one version of the app under test; the held-out score comes from the test split, and the train score from the train split.

**Order and structure**

1. The variants table comes before the cases table.
2. Each variant has exactly one row, which holds a one-line description of its change, the held-out score with its interval, and the train score.
3. That row also carries the guardrail and cost columns of the hillclimb status table.
4. The best variant is marked.
5. The cases table has one row per case, with all variants' scores next to one another and rises and falls marked.
6. The cases table can be sorted, or it is grouped by `tags[0]` and gives a mean per group.

**Evidence**

7. Following a cell's link leads to its trace file, wherever such a file exists. If you are the session that proposes changes, do not open links to test-split files while checking.
8. Every round displays the first line of its `change.md` along with its diff.

**Emphasis**

9. The interval, or the words "within noise", appear right beside the score that they qualify.
10. Colour and bold type are used only on changes that clear noise.

Items 4 and 10 are easy to confuse. Marking the best variant identifies a row, while colour or bold on a change claims that the change clears noise. A difference that sits within noise stays in plain type and is labelled as such.